**Q: Every time I open a Claude Code session from the session list, VS Code puts it in a new editor group and rearranges my layout. Can it open where I'm already working?**

It can. The Claude Code VS Code extension gained the `claudeCode.openSessionsInActiveGroup` setting in version 2.1.335, released on December 3, 2026. An editor group is one of the panes of tabs in the VS Code editor area. This setting opens sessions from the session list in the active editor group instead of a new one.

Look for it by name in your VS Code settings:

```
claudeCode.openSessionsInActiveGroup
```

The setting was described for sessions opened from the session list, which is the case you're asking about.